An apartment-maintenance triage bot built on Claude is being tuned while its developer is in meetings. She comes back to find the run halted instead of finished, right after a patch that edited one of the eval harness's own files.

The halt is intended. In eval hill-climbing (changing a Claude-powered app each round and re-scoring it on a fixed eval), the state file `_state.json` has a `harness_paths` list. When a round's patch touches a path on that list, the next run stops for `--approve-harness`. The right handling is to show the user the diff and wait for their OK rather than run the round unattended. She should read the diff, decide whether the harness edit is acceptable, and give her OK only then. Patches that stay outside `harness_paths` do not trigger this stop.